**400 error after changing only the model name**

*Haven't adopted API version `2026-10-21`. Pointed our Messages API request at `claude-opus-4-8`, still sending `top_k`, and got a 400. Why?*

`top_k` is the first thing to check. On API versions earlier than `2026-10-21`, Claude 4.7 and later models, along with Claude Mythos Preview, can return a 400 error when a request sends `temperature`, `top_p` or `top_k`. Claude Opus 4.8 belongs to that group, so staying on an older API version doesn't protect your request.

Drop all three parameters and guide Claude with prompting. Doing so also prepares you for the version upgrade: starting with `2026-10-21`, sending any of them produces a 400 error on every model.